**Claude Sonnet 5 at a glance for prompt authors**

Claude Sonnet 5 shows particular strength in coding and agentic tasks, and it performs well out of the box on prompts written for Claude Sonnet 4.6. Some behaviors still often require tuning. Response length follows task complexity. The effort parameter, which trades capability for speed and cost, defaults to `high`. Adaptive thinking runs whenever a Claude API request omits the `thinking` field, which is a change from Claude Sonnet 4.6.